# Decision guide: share a Claude skill with colleagues, or publish it?

A user in a Claude Team or Enterprise organization who has built a skill or plugin can distribute it in three ways, each controlled by its own organization setting.

**A few named colleagues need it.** This depends on the **Skill sharing** toggle, which lets users share with specific people.

**A whole group needs it.** This depends on **Share with groups**, a separate toggle that works independently of Skill sharing. With either kind of share, recipients find the item in the **Shared with you** section of their skills list.

**It belongs in the organization library.** Neither toggle governs this. Adding items to the library is controlled by the **Publishing** setting.

## Choose sharing when the item's owner should stay in control

A shared item is view-only: recipients can enable and use it but can't edit its contents, and it stays off until each recipient turns it on. When the person who owns the item saves a new version, everyone it is shared with gets the update at next use. That person can revoke anyone's access at any time, and a recipient who leaves the organization loses access automatically.

## Choose publishing when the organization should manage it

Published items are managed by the organization, so they remain in the library even if the author leaves. They are handled on the "Inventory" tab of Organization settings > Plugins & skills. There, a row's menu button sets Default access (Available to install, Installed by default, Not available, or Required) and group-specific access under "Group access…". The same menu shows details and files, shows version history, and copies a link to share with users.